A custom cabinetmaker has about twenty clients, all kept in his head and a notebook. He has no CRM (software for tracking customers) and assumes that finding a pattern in his best clients requires one.

The lead-finder skill in Anthropic's Small Business plugin covers this case. Its method for deriving an Ideal Customer Profile, a description of the customers worth finding more of, still works with very little data. It simply runs by hand, in three moves:

1. Read the twenty customers.
2. Ask which five the owner would clone.
3. Find what those five share.

The profile still rests on customers who already pay, which is the basis of the method. There is a floor, however: with fewer than about ten customers, the skill tells Claude to say that no statistical pattern exists yet.